The director of a trade body has a yearly sector review due and wonders how much calendar time an AI model has saved on a comparable job. Anthropic's case study on Audience Strategies gives two figures for one such project, the annual "State of Electronic Music" report on the UK's electronic music sector. With Claude, the whole creation timeline fell from 3 months to 4 weeks. The writing phase alone, which had previously taken 4 weeks, shrank to just a few days. Audience Strategies reached these results by integrating Claude into its research and writing workflow: the team uploaded interview transcripts to dedicated Claude projects and prompted Claude to summarize them, sort insights by report section and extract quotes. Both figures are the case study's account of this one company's report.